A tester on a retail support project finds that the rule against returning ineligible orders exists only as a sentence in a prompt. She asks how to make the rule hold, and how to prove that it does.

The support-desk example plan in Anthropic's single-agent-loop-kit repository (audit dated 2026-10-08) met the same case. The `returns` prompt said "NEVER create a return unless eligible", but `backend.create_return` did not check. When the plan listed folding `returns` into the main agent, it attached a hard requirement: `create_return` refuses ineligible orders in code.

The plan named two checks. A direct tool call that bypasses the model tests the refusal in the tool itself. Tasks t05 and t06 of the golden eval, the end-to-end tasks in `evals/golden.jsonl`, cover the path through the model. The tester can set up the same pair of checks.